Get Connector (`GET /v1/organizations/connectors/{connector_id}`) on the Claude API has an example 200 response with these fields: `id`, `created_at`, `created_by`, `directory_connector`, `enabled`, `installation_source`, `managed_auth`, `name`, `tool_policies`, `type`, `updated_at`, `updated_by` and `url`. Every entry in `tool_policies` pairs a `tool_name` with a `max_permission`:

```json
"tool_policies": [
  {
    "max_permission": "allow",
    "tool_name": "tool_name"
  }
]
```

The endpoint is part of the beta Connectors API, for Claude Enterprise organizations only and not for Claude Platform (Claude Console) organizations or those with HIPAA readiness enabled.